Working interface code, whether in HTML/CSS/JS, React, Vue or another option, is asked to meet four requirements. It should be production-grade and functional. It should be visually striking and memorable. It should hold together around a clear aesthetic point of view, and every detail should be meticulously refined. Claude receives this standard from frontend-design, a skill (a set of custom instructions that extends Claude's capabilities) for building web components, pages and applications. Anthropic presented it as an example in an article on how to create Skills, published November 19, 2025.